**Claude Opus and Claude Fable IDs on the Anthropic-managed offering**

Claude Opus has six non-deprecated versions on Claude Models on Google Cloud (Anthropic managed), and Claude Fable has three.

| Model | ID |
| --- | --- |
| Claude Opus 5.6 | `claude-opus-5-6` |
| Claude Opus 5.5 | `claude-opus-5-5` |
| Claude Opus 5 | `claude-opus-5` |
| Claude Opus 4.8 | `claude-opus-4-8` |
| Claude Opus 4.7 | `claude-opus-4-7` |
| Claude Opus 4.6 | `claude-opus-4-6` |
| Claude Fable 5.2 | `claude-fable-5-2` |
| Claude Fable 5.1 | `claude-fable-5-1` |
| Claude Fable 5 | `claude-fable-5` |

Each ID goes in the request's `model` field.